A telecom provider runs one Claude support chatbot for billing disputes, phone repairs, roaming plans and home broadband faults. Better prompts and extra tools have already been tried, and the developer now wants each kind of request handled by a setup made for it.

When a Claude chatbot covers extremely varied tasks, a separate intent classifier is worth considering. The classifier routes the customer's initial query. Adding it to an existing application means building a decision tree: queries pass through the classifier first and then go on to specialized conversations. Every specialized conversation has its own tools and its own system prompt.

Here a broadband fault would reach a conversation set up for troubleshooting, while a disputed charge would reach one set up for billing. The routing needs one more call to Claude, which can add latency.